**Q: A coworker told me Claude Platform on AWS mirrors the Claude API model for model when it comes to programmatic tool calling. True?**

Close, but the Mythos family is missing. For programmatic tool calling (Claude calling your tools from code in a code execution container), Claude Platform on AWS lists none of Claude Mythos 5.2, Mythos 5.1, Mythos 5, or Mythos Preview, all of which the Claude API does list.

Through the Messages API on Claude Platform on AWS, you can use it with Claude Fable 5.2, Fable 5.1, and Fable 5; Claude Opus 5.6, Opus 5.5, Opus 5, Opus 4.8, Opus 4.7, Opus 4.6, and Opus 4.5; Claude Sonnet 5.6, Sonnet 5.5, Sonnet 5, and Sonnet 4.6; and Claude Haiku 5.5. The code execution tool must be version `code_execution_20260120` or later.